**Case files can't grant themselves more access**

Listing a tool in an eval case's `allowed_tools` field, or in a skill's `allowed-tools` frontmatter, doesn't extend what a Claude Code plugin eval run may do. The person running the suite opts in on the command line, run by run. A mod inside the plugin is the exception, since it can approve a call exceeding a grant when Claude Code's built-in guard doesn't block it. With `claude plugin eval` (v2.1.269 and later), tools outside the read-only set need `--allow-tools`, and a case's `scaffold_script` needs `--scaffold`.